**I came back to a huge Claude Code session after a break and it continued from a summary. What happened?**

Claude Code likely compacted it while it sat idle. On the one-hour prompt cache, which is what you get on a subscription, Claude Code can compact an idle session that holds about 200K tokens or more. Compacting replaces the history with a summary, and you carry on from there.

The prompt cache is what discounts re-reading old context, and that context costs full price once the cache expires. If you don't need the history at all, a fresh session still costs less than continuing from the summary.